**Q: Since openshell-policy trims each agent's access down to what it really uses, can I sign a generous ceiling and rely on the trimming to stop a hijacked agent?**

No. The README of the `openshell-policy` quickstart (anthropics/claude-quickstarts) says the ceiling, the signed cap on an agent kind's network access, is the security boundary in both the Discover and Run phases. Growing, promoting and shrinking, the steps that adjust a policy to match use, keep standing access close to what the agent uses, which limits what an accident can touch. They are no defence against an agent turned against you, which can ask for anything inside the ceiling and be given it. The README advises signing only a ceiling you would accept an agent holding all of, and reading the threat model in `ARCHITECTURE.md` before relying on the quickstart.